**I'm new to this and want Claude on my phone so I can tidy up my chats there. What name should I look for in the app store?**

Search for "Claude by Anthropic." That is how Claude for iOS is listed on the App Store, and Claude for Android carries the same name, "Claude by Anthropic," on Google Play. So whether you have an iPhone or an Android phone, the listing title is identical. Both mobile apps let users of Anthropic's consumer products, such as Claude Free and Claude Pro, rename and delete their conversations, and deleting asks for a confirmation in either app.